Algebra worksheets for a tutoring site come from Claude, and a symbolic solver checks every worked answer before publication. To be safe, the developer has all worksheets generated at the `high` effort level, even though most are easy.

Because a verifier already exists, a cheaper pattern on the Claude Platform applies: re-running failures. Effort is a per-request setting that trades cost for intelligence, so it can differ between a first attempt and a retry.

1. Generate every worksheet at `low` effort.
2. Pass each one through the solver.
3. Regenerate only the rejected worksheets at `high` effort.

In Anthropic's tests, this cost about 40% less than running everything at `high`, at the same pass rate. The result is internal and directional. The pattern depends on having tests or a verifier that can identify the failures.